Step one passes and step two can't authenticate. That is the pattern in the GitHub Actions workflow of a public library's catalog app, which writes its identity token to a file once and then calls the Admin API with several `ant` commands.

GitHub Actions tokens carry a `jti` claim, and by default workload identity federation accepts such a JWT only once. The first process used it up. With the federation environment variables, the file named in `ANTHROPIC_IDENTITY_TOKEN_FILE` needs a fresh JWT before each new process and before each token refresh, so a long-running SDK script needs new JWTs too.

For a series of `ant` commands, such as `ant beta:organization:workspaces list` followed by `ant beta:organization:api-keys list`, a federation profile is the better fit. It saves the access token between commands.